**After adopting Claude's security tools, what work is left for the scanners already in our CI pipeline?**

They have a layer of their own. In the defense-in-depth stack around Claude Code, your existing static analysis and dependency scanners form the CI layer, and they cover three things: language-specific rules, supply-chain checks, and policy enforcement. Claude's tools work at other stages. The security guidance plugin acts in the session as Claude writes code, the Claude Security plugin runs deep scans on demand or on pull requests, Code Review (Team and Enterprise plans) reviews pull requests, and the managed Claude Security product (Enterprise plan) monitors connected repositories.